A paralegal sorting a contract dispute notices that one budget meeting turns up four times: on the calendars of three different managers and in a recap email sent afterward. She worries that the timeline will make it look as if four meetings took place.

The `/chronology` skill of the litigation-legal plugin, in Anthropic's claude-for-legal GitHub repository, handles this in Step 4 of its workflow, the de-duplication step. The skill tells Claude that the same event often surfaces in multiple documents and that these appearances must be merged. Its own example matches her case: a meeting on three calendars that produces a summary email is "one event with four sources," not four events. The merged entry cites all of them, so her timeline shows a single row for the meeting, with the three calendar entries and the email listed beside it.